A museum exhibit coordinator spends her afternoons copying Claude's suggestions out of one browser tab and pasting them into her planning app in another. She wonders whether Claude could work in the app with her.

It can, where the app's connector supports it. On November 10, 2026, Anthropic announced that its partners can embed their apps directly in Claude, so that a user and Claude work in the same tool, on the same screen, without switching tabs. The feature extends interactive connectors, which bring a live view of a connected tool into Claude.

With a supporting connector, the coordinator opens the tool beside her conversation, or expands it to full screen, and asks Claude to work alongside her and make the changes directly. Whether her own app can do this depends on its connector.